Olumide's team uses Claude Platform on AWS. He copied a key-registration command from a friend whose company calls Anthropic directly, and he notices that its address doesn't mention AWS or a region anywhere.

The operation is Create External Key, which creates a KMS key config owned by the caller's organization. On Claude Platform on AWS it is called at an AWS hostname instead of `api.anthropic.com`:

```
POST https://aws-external-anthropic.$AWS_REGION.api.aws/v1/organizations/external_keys
```

The region variable `$AWS_REGION` goes into the hostname, while the path `/v1/organizations/external_keys` stays as it was. Changing the URL is only part of the edit, because the AWS curl example also replaces the Bearer API key with AWS SigV4 signing and adds an `anthropic-workspace-id` header. Olumide should check his key too: on this platform alias ARNs are rejected, and an organization's own key must be a single-Region key.